**Q: I've made a service account for Claude Tag and given it its roles. What lets Claude actually act as it?**

Two more steps in Google Cloud. First, enable the IAM Service Account Credentials API in the project that holds the service account. Second, grant the **Workload Identity User** role (`roles/iam.workloadIdentityUser`) to the federated identity. Put that grant on the service account's own IAM policy, not on the project.

The member is the same one a Claude Tag connection without a service account uses: a `principal://` member ending in one agent's full subject, or a principal set for all of your organization's agents:

```text
principalSet://iam.googleapis.com/projects/123456789/locations/global/workloadIdentityPools/claude/attribute.org/<your organization ID>
```

Substitute your project number, pool ID, and organization ID. The principal set requires mapping `attribute.org` from `assertion.tenant` on the workload identity provider.